The right place for a direction to Claude in Slack depends on its reach. A requester's single ask goes in the message, known as the task prompt. Anyone in a channel can tell Claude to remember something, which writes channel memory. Text that should follow a bundle of access wherever it applies goes in the **Instructions** section of the bundle's page, written by an Owner or Claude Tag admin. Standing guidance for all of Slack, a workspace or a channel goes in custom instructions. Together these are Claude Tag's four instruction layers.